**How to bring problems and files into the chat with the Claude Code 2.1.331 VS Code extension**

Version 2.1.331 of Claude Code added several menu entries to its VS Code extension and changed how proposed edits are accepted.

**To hand over an error or a failed test:**
1. Open the quick fix menu on an error or a warning, or go to a failed test in the test peek or the Test Results view.
2. Choose "Fix with Claude Code". The problem is placed in the chat box.

**To get help with a merge:** choose "Resolve Merge Conflicts". It appears in the editor title of a file that has merge conflicts and in the Merge Changes group in Source Control.

**To attach context:**
- For a notebook, pick "Add Cell to Chat" from the cell menu. The cell is attached together with its outputs or its error.
- For a changed file, right-click it in the Source Control view and pick "Add to Chat".
- For a file that is already open, use the @ file menu. Files of open editor tabs are listed first, and the most recently used is on top.

**To accept a proposed diff by saving it:**
1. Click or type in the proposed side, which is the right side.
2. Save. A save accepts the diff only after that click or typing. A notification appears when a save is refused or when closing with Save applies nothing.

**To answer a diff from a terminal session:** click Accept or reply in the terminal. Such diffs open without moving keyboard focus, and they open beside a file that has unsaved changes.